An IT coordinator at a logistics firm gets a question from a new dispatcher: can she carry over what her previous AI assistant knew about her into the company's Claude account? Before answering, the coordinator needs to know whether the company's plan allows it.

The feature is Claude memory import, which brings memories from other AI providers into Claude. It is offered on Free, Pro, Max, Ultra, Team, and Enterprise plans, on the web and in Claude Desktop. There is one exclusion: Enterprise organizations that use the legacy memory experience don't currently have imports.

If the firm is on Enterprise, the coordinator should check which experience it has. Seeing Memory in Settings > Capabilities, or a "Generate memory from chat history" setting in the updated Settings layout, indicates the legacy experience, and in that case an Enterprise user can't import for now.